# Planning Note: A Slide-Building Agent and Its Sandbox Type

Our next Claude Managed Agents (beta) project turns quarterly figures into presentation decks. Two early choices interact: where the agent's skills come from, and whether sessions run in a cloud sandbox or a self-hosted one, where our own worker supplies and runs the file and bash tools.

Skills, the on-demand resources that give an agent specialist know-how, reach it in two ways. They can be discovered in a GitHub repository that the session mounts through the `github_repository` resource, or attached through the `skills` array of the agent definition.

The first draft of the plan stored a deck-building skill in our repository's `.claude/skills` directory and ran sessions self-hosted. That combination fails. Self-hosted sandboxes don't support `github_repository` resources, so repository skills load in cloud sandboxes only. If we keep a skill in the repository, the session has to be a cloud one.

Part of that skill also duplicated work that Anthropic already ships. Pre-built skills cover common document tasks and are referenced with `type: "anthropic"` and the skill's name as `skill_id`: `"pptx"` for PowerPoint, `"xlsx"` for Excel, `"docx"` for Word and `"pdf"` for PDF. In the TypeScript SDK they are attached when the agent is created, in the same object as `name`, `model` and `system`:

```ts
const agent = await client.beta.agents.create(
  {
    name: "Deck Agent",
    model: "claude-opus-5-6",
    system: "You turn quarterly figures into slide decks.",
    skills: [
      { type: "anthropic", skill_id: "pptx" },
      { type: "anthropic", skill_id: "xlsx" },
    ],
  }
);
```

Our template rules can be added to that array as a custom skill, in the form `{ type: "custom", skill_id: "skill_abc123", version: "latest" }`, once the Skills API has issued an ID.